The `limited` policy makes a Claude Managed Agents environment deny network access by default. Three optional fields in the same `networking` block open access back up. `allowed_hosts` lists permitted hosts. `allow_package_managers`, which defaults to `false`, permits registries such as PyPI and npm. `allow_mcp_servers`, also `false` by default, permits the agent's configured MCP server endpoints. Because all three can be omitted, this block is complete:

```json
{
  "networking": {
    "type": "limited"
  }
}
```